**My notes on Claude API tracing date from early December 2026. Our stack mixes MCP servers, the advisor tool, and the OpenAI-compatible endpoint. What spans did I miss?**

All three gained coverage. API tracing exports spans, which are records of individual operations, to an OpenTelemetry destination.

On December 15, 2026, requests to the OpenAI-compatible endpoint, `POST /v1/chat/completions`, got an `anthropic.chat.completions.create` span. That same day, each request or notification that the API sent to your MCP servers got an MCP client span, on the Messages API and in Managed Agents sessions.

On December 16, 2026, each call that the advisor tool made to its model got an `anthropic.model_request` span, carrying the advisor's model and token usage.